Between appointments at her hair salon, Lena rarely has more than ten free minutes. She wants to learn Claude in pieces that fit those gaps.

The Claude Academy collection "Claude for small business" includes six short tutorials, each lasting 4 to 7 minutes:

- "Getting started with Claude" (5 min)
- "Get started in Claude Cowork in three steps" (4 min)
- "Choosing between Claude Cowork or Chat" (5 min)
- "Choosing a Claude model for knowledge workers" (7 min)
- "Getting started with connectors" (4 min)
- "Intro to Projects" (7 min)

Since the longest runs 7 minutes, any one of them fits into a break between clients. As a newcomer, Lena can begin with "Getting started with Claude" and pick up the tutorials on Claude Cowork, model choice, connectors, and Projects on later breaks. The collection is at https://academy.claude.com/collections/small-business.